A call center supervisor has a team that will soon guide patients through intake forms while seeing the same page the patient sees. He needs an outline for the training session. The Form Completion Assistant use case in the partner-built Zoom plugin for Claude lists four subjects for agents who work with co-browsing, the shared form view provided by the Zoom Cobrowse SDK.

1. Which fields are masked versus visible. A masked field is hidden from the agent; in the use case's workflow example, the agent sees an SSN as `***-**-****`.
2. How to use annotation tools effectively. In that same example, the agent highlights a field on the customer's screen with a pen tool.
3. When to suggest breaks for complex forms.
4. Privacy compliance requirements.

The use case's cost estimate allows 4 hours of training per agent.